**Choosing the scopes that a federated token receives (Claude API)**

Not every scope can necessarily be granted through an API call authenticated with an OAuth token. In the Claude API, such a caller can create and manage federation rules that grant `workspace:developer` or `workspace:inference`, while a rule granting something else, `org:admin` for instance, may require a Console session. Whichever scopes the minted access token should carry are written as one space-separated string in the federation rule's `oauth_scope` field.